Replaying a Claude Sonnet 5.5 conversation from a different, unlinked account produces a successful request, yet the model doesn't receive everything that was sent. The API removes certain blocks first, because they function only in the originating account or one linked to it. These are the thinking blocks that Claude Sonnet 5.5 generated, which are also tied to their model and conversation. The account restriction leaves blocks from earlier models alone.